To have Claude sort user-generated text into groups such as "ALLOW" and "BLOCK", a single prompt carries both the policy and the text being judged. Each category comes with a detailed description, or with examples, of the content that belongs to it. The text to classify is placed in the prompt alongside them, followed by a request to categorize it using those guidelines. This pattern is the basic approach taught in "Building a moderation filter with Claude", a Claude Cookbook recipe from March 3, 2024.